# Hooks in the lifecycle of a Claude Code subagent

Hooks run at defined events in Claude Code, such as a tool call. For subagents, the assistants that handle delegated tasks in their own context windows, hooks can be configured in two places. Those written in the subagent's frontmatter run only while that subagent is active. Those written in `settings.json` are session-wide and fire inside subagents as well.

Delegating work therefore does not move it outside the session's tool hooks. When a subagent calls a tool, the `PreToolUse` and `PostToolUse` hooks in `settings.json` fire the same way they do for the main conversation. The same reach applies to tool event hooks from settings files generally, from managed policy settings, and from plugins.

Three events are the most common in frontmatter. `PreToolUse` fires before the subagent uses a tool and `PostToolUse` fires afterward; the matcher of each is compared with the tool name. `Stop` has no matcher input and fires when the subagent finishes. At runtime, Claude Code converts it to `SubagentStop`.

Frontmatter hooks are tied to the agent definition, which can run in more than one role. They fire when the agent is spawned as a subagent, whether through the Agent tool or an @-mention. They also fire when the agent runs as the main session, selected with `--agent` or the `agent` setting, and in that case they run alongside any hooks defined in `settings.json`. For a project-level subagent, frontmatter hooks run only after the workspace trust dialog is accepted for the folder that contains the agent file.